Tidying a project folder in OneDrive, Kenji asks Claude to rename a tagged plan, open a password-protected spreadsheet, and overwrite a memo marked "General." All three requests fail.

His organization uses sensitivity label blocking, a beta feature for Claude Enterprise plans that keeps Claude away from content with chosen Microsoft Purview sensitivity labels. In the Microsoft 365 connector, files follow these rules:

- Opening or downloading a file with a blocked label gives Claude a notice instead of the content. The same happens when the label can't be determined, as with a password-protected file.
- Renaming, moving, copying, or deleting such a file is refused.
- Replacing a file's content is refused when Microsoft reports any label on it, blocked or not, because replacement could remove the label.

The last rule covers the memo. His own Microsoft 365 permissions haven't changed, so Kenji can still use them directly.